Priya inherited a Ruby codebase from a colleague who left last month. She uses Claude Code for most of her daily work and wanted to know whether Anthropic offers something made for Ruby, so that the tool would have language-aware help with her files.

The answer is the ruby-lsp plugin. Its README describes it as a "Ruby language server for Claude Code, providing code intelligence and analysis." It lives in Anthropic's GitHub repository anthropics/claude-plugins-official, in the folder `plugins/ruby-lsp`. That repository uses its `/plugins` directory for internal plugins that Anthropic develops and maintains, so ruby-lsp is one of Anthropic's own. To set up the language server, Priya needs Ruby 3.0 or later, and the recommended command is:

```bash
gem install ruby-lsp
```